**Q: What do the dates in Claude API tool types like `bash_20250124` mean? Will my integration break when a newer date ships?**

The `_YYYYMMDD` suffix is the tool's version, and most Anthropic-provided tools carry one in their `type` string. Anthropic releases a new version when the tool's behavior, schema or model support changes. Older versions remain available so that existing integrations continue to work, so a new date alone doesn't force a migration.

Check compatibility when you change models, though, because supported models vary by tool and by tool version. For web search and code execution you can do this programmatically: the Models API lets your code check whether a model accepts either of those tools.